# Cheat sheet: four questions to ask of each block

A Claude API stream that uses server-side fallback (beta `server-side-fallback-2026-07-01`) can be refused partway through. A `fallback` block then marks the handover, for example from `claude-fable-5` to `claude-opus-4-8`, and the first model's blocks remain ahead of it in `content`. This is the one situation in which the assistant turn needs editing before it's sent back. Ask these questions in order and stop at the first yes.

**1. Is it a `fallback` block?** Keep it at its original spot. Its position is how the API validates nearby thinking, and a request carrying thinking from both sides is rejected when the block has been dropped or shifted.

**2. Does it come after the last `fallback` block?** Keep it, whatever its type.

**3. Is it `text`, or a `server_tool_use` block that has a result?** Keep it. The server tool call travels together with its result.

**4. Is it one of the following?** Leave it out.

* `tool_use`, a client tool call, which also gets no `tool_result`
* `server_tool_use` with no result
* `thinking` or `redacted_thinking`
* `connector_text`, which carries the text that some responses place between tool calls

A sample turn, listed by block type:

```text
received:   redacted_thinking, text, tool_use, connector_text, fallback, thinking, text
sent back:  text, fallback, thinking, text
```

Two `thinking`-type blocks get opposite treatment here because they sit on opposite sides of the handover. With several handovers in a turn, only the last `fallback` block sets the boundary, though all of them are kept. If the request enables Resumable Messages, separate rules govern which blocks stay in `content`.